An engineering manager is asked whether his team should automate everything their coding agent does into long-running cycles. He first needs a definition he can share, and a sense of how far to go.

The Claude Code team defines loops as "agents repeating cycles of work until a stop condition is met." It sorts loop types by four questions: how the loop is triggered, how it is stopped, which Claude Code primitive (such as `/goal` or `/loop`) is used, and what type of task is most appropriate for it. The manager can put those four questions to any piece of his team's work.

On scope, the Claude Code team advises restraint. Not all tasks require complex loops, so he should start with the simplest solution and use loop patterns selectively.